**What does the Java builder look like when my gateway wants a bearer token and Claude wants a key? Snippet please, Anthropic SDK v3.**

Put both headers on the builder by hand with `putHeader`:

```java
AnthropicClient client = AnthropicOkHttpClient.builder()
    .putHeader("Authorization", "Bearer " + gatewayToken)
    .putHeader("X-Api-Key", apiKey)
    .build();
```

Calling `.apiKey()` and `.authToken()` on the same builder was how Java v2 sent both, but v3 (API version `2026-10-21`) allows at most one credential and `build()` throws an `IllegalStateException` when it finds two. The snippet is only half of the setup. Your gateway has to remove the `Authorization` header before the request reaches the Claude API, which expects a single credential per request.